The FiftyOne plugin is a listing in the Claude plugin marketplace. It is meant for building high-quality datasets and computer vision models, and it does so through FiftyOne, an open-source platform made by Voxel51. Its marketplace summary names visualizing datasets, analyzing models and finding duplicates among the things it does, all in service of that dataset and model work.